A script that provisions Claude Platform workspaces can set their permitted and fallback inference geographies at creation, then adjust them later. For later edits, only the changed field needs sending, because an Update Workspace request preserves whatever it omits. The fields are `allowed_inference_geos` for the permitted list and `default_inference_geo` for the fallback. Both belong in Admin API Create Workspace or Update Workspace requests, placed within an object named `data_residency`.